**I edited my plugin's description in the repo, so why does the listing show different text?**

*Experienced plugin author here. I changed the wording in my files, but the Claude directory listing still has the old short description. What controls it?*

A plugin listing in the Claude directory takes its name and short description from `plugin.json` and the README of the version that is currently live. Editing those files is the right move, but the listing changes only once a new version containing the edits is published, so push to the tracked branch or tag and check that the version went live. One exception can explain a mismatch even after that: if an Anthropic reviewer edited the name or short description during review, the listing keeps the reviewer's text for that field.